**Q: The proxy in front of our observability backend bounces large requests. What do I adjust on the Claude tracing side?**

Lower the span content limit. In Full content mode, Claude OpenTelemetry spans carry prompts and responses, up to 0.75 MB per span by default. That figure sits below the 1 MB request limit that many observability platforms and proxies have. When your platform, or a proxy ahead of it, rejects large requests, a smaller limit is the fix.

Set `traces.max_content_bytes` in the Anthropic SDK (the spelling differs in some languages), or **Maximum content size in MB** for a destination in the Claude Console. Content over the new limit is shortened, and the span gets `anthropic.content.truncated` set to `true`.